`egress.allowed_hostnames` and `mcp.allowed_hostnames` both accept exact hostnames on a self-hosted Claude Managed Agents server, yet they read a portless entry differently. The egress list names public hosts that sandboxes can reach through the egress gateway. There, `api.example.com` allows port 443 for `https` URLs and port 80 for `http` URLs, while `api.example.com:8443` allows 8443 alone. The MCP list names the MCP servers that the server can connect to, and a hostname without a port in that list allows every port.